# A conversation about timing: when does a customer's EFS key start to count?

Two engineers at a company on Claude Platform were planning Enterprise Frontier Safeguards (EFS) for a long-standing customer. The customer would hold its own Google Cloud Storage bucket.

**Maya:** They asked whether they need their own encryption key.

**Tomás:** It's optional. And make sure they don't confuse it with the bucket's key, because those are two separate keys.

**Maya:** If they bring one, does it cover what has already been written?

**Tomás:** No. Only data written after the key takes effect is protected by it.

**Maya:** Could we attach one as a trial and pull it out later?

**Tomás:** Attaching a key is permanent. You could archive the workspace and delete the customer's user profile, and you still couldn't delete Anthropic's record of that key. The bucket has a lasting effect as well. From the first successful attach, it's tied to our organization, and that holds for Amazon S3 too. During the beta we talk to our Anthropic account team before attaching their bucket or registering their key.

**Maya:** Their traffic runs through a workspace we've had for a while. What happens to it?

**Tomás:** Is that workspace already linked to them, meaning tied to their user profile?

**Maya:** No.

**Tomás:** Then we create a new workspace linked to them and move the traffic over. A customer who already has a linked workspace goes through a different procedure, the one for workspaces already linked to a customer.